# Allowing every host for a Claude Tag Bundle

When the sessions that can use a Claude Tag Bundle should not be limited to named hosts, a single allow rule can cover them all. Create the rule, known as a Bundle Domain, with the beta Claude API endpoint `POST /v1/organizations/claude_tag/bundles/{bundle_id}/domains`, and make `*` the only entry of `match.hosts`. Blocking every host the same way is not possible, since a block rule cannot use `*`. A mixed list is not permitted either:

```json
{"hosts": ["*"]}
```

is a valid `match` for an allow, while `{"hosts": ["*", "example.com"]}` is not.